**Wiring cache diagnostics into a chat loop**

*Experienced Go dev, first time with Claude's cache diagnostics. I have a loop that sends one request per user turn. How should it fill the diagnostics field as the conversation advances?*

Send `Diagnostics` on every turn, and vary `PreviousMessageID`. The opening request has no earlier message, so it carries an explicit null. Each later request carries the ID of the previous response:

```go
// first turn
Diagnostics: anthropic.DiagnosticsParam{PreviousMessageID: param.Null[string]()},

// later turns
Diagnostics: anthropic.DiagnosticsParam{PreviousMessageID: anthropic.String(previous.ID)},
```

Your loop therefore has to hold on to the last response as `previous`. The `param` package is the Claude Go SDK's `.../v2/packages/param`. An empty `anthropic.DiagnosticsParam{}` cannot stand in for the first form, because it sends nothing.